"It says it can't find us, but I set it up ten minutes ago." The speaker builds a chord-suggestion tool for songwriters. He had just created a Claude Platform organization, then opened Anthropic's Verification Portal and clicked **Refresh** on the company's linked cloud account. The portal answered: “No Claude Platform organization was found for this account”. He was about to write a support ticket.

His case calls for a short wait first. When the Claude Platform organization was created recently, the fix for this message is to click **Refresh** again in a few minutes. That advice is tied to the condition of recent creation.

For more help, he can contact his Anthropic account team or Anthropic support, giving his organization's name, the account's ID, and the exact message.